A support team lead asks how refunds are escalated. The results include a page from the company wiki, a finalized process document, an announcement email and notes from a meeting. He wants to know which of them deserves the most trust.

The knowledge-synthesis skill in Anthropic's enterprise-search plugin gives Claude an authority scale, a ranking of source types that feeds into confidence. An official wiki or knowledge base ranks highest, because it is curated and maintained. Final versions of shared documents rank high, since they are intentionally published. Email announcements also rank high, as formal communication. Meeting notes rank moderate-high, because they may be incomplete.

For the lead's question, the wiki page carries the most authority, the final document and the announcement email come next at the same level, and the meeting notes sit a little below them.